**Stops and signals: two kinds of limits for Claude agents**

Stops and signals are the two kinds of limits that can bound the longest task of an agent on the Claude API. A stop is enforced from outside the model, either by your code or by the API; a timeout and `max_tokens` are examples. A signal is a count the model can see and pace itself to, such as a task budget or a clock shown in the conversation.